**Amazon Bedrock, not bedrock-runtime. Claude Sonnet 5.6 with progress updates: supported?**

Claude Sonnet 5.6 isn't listed there. On Amazon Bedrock, progress updates (the short notes that Claude writes between tool calls, shown by setting `thinking.display` to `"updates"`) are in beta on the Messages API for five models only: Claude Fable 5.1, Claude Mythos 5.1, Claude Fable 5, Claude Opus 5.5 and Claude Sonnet 5.5.

Amazon Bedrock (bedrock-runtime) is a separate platform entry with a longer list, which adds Claude Fable 5.2, Claude Mythos 5.2, Claude Opus 5.6 and Claude Sonnet 5.6. So either stay on Amazon Bedrock with Claude Sonnet 5.5, or use bedrock-runtime for Claude Sonnet 5.6. Both need the `thinking-display-updates-2026-08-18` beta, which bedrock-runtime takes in the `anthropic_beta` array of the request body.